**Design note: one reply that carries both an analysis and a chart script**

In the Claude Cookbook recipe "Using Haiku as a sub-agent" (published March 13, 2024, written for the Anthropic Python SDK), a single request asks Claude Opus 5.5 for two things: an answer about Apple's quarterly net sales in the 2023 financial year, and matplotlib code to accompany it.

```python
response = client.messages.create(model="claude-opus-5-5", max_tokens=4096, messages=messages)
generated_response = "".join(block.text for block in response.content if block.type == "text")
```

Because both parts arrive in one string, the closing Step 7 has to take them apart. It extracts the matplotlib code, prints the non-code part, and executes the code to visualize the trend. The boundary comes from the prompt, which asks for the code within `<code>` tags.

This design has two consequences.

The first concerns what counts as prose. Once the recipe's parser has found both `<code>` and `</code>`, it keeps as non-code text only what precedes the opening tag, where `start_index` is that tag's position in the reply text:

```python
non_code_response = response[:start_index].strip()
```

A closing remark placed after `</code>` is therefore never printed.

The second is that the chart depends on the reply reaching its code block. In the recipe's sample run, the Claude Opus 5.5 response, requested with `max_tokens=4096`, ended in the middle of a table with no `<code>` block written yet. Step 7 printed the partial analysis followed by "No matplotlib code found in the response.", and there was no graph.

Execution in the recipe uses Python's `exec` for demonstration only; in production, a sandboxed environment should run the model-generated code.